To bring earlier work from the closed desktop app into Claude, a former Claude Science user goes to claude.ai/move-claude-science. That address exists because the product moved: the standalone desktop app has shut down, and its replacement is a capability that gets switched on within Claude itself. Anyone looking for Claude Science today should therefore look inside Claude and turn it on there instead of searching for the old app.